**Team Briefing: Questions About Deploy on AWS**

*What must be in place before anyone uses the plugin?* Deploy on AWS, which is listed in the Claude plugin marketplace, needs the AWS CLI (the command line tool for Amazon Web Services) and configured credentials for it.

*How is it invoked?* Its deploy skill responds to ordinary language. Prompts such as "deploy to AWS" and "host on AWS" trigger it, and so do "estimate AWS cost" and "generate infrastructure".

*Where does its information come from?* The marketplace listing names three MCP servers, which are programs that give an AI model access to tools and data through the Model Context Protocol. Each has its own job:

- `awspricing` performs real-time cost calculations.
- `awsiac` provides best practices for infrastructure as code, the approach of defining cloud resources in files.
- `awsknowledge` validates architecture and supplies AWS documentation.

*How does it treat security?* Security defaults are applied at code generation time. A security check also runs ahead of every deployment, according to the listing, so security is addressed once when the code is produced and again before it is deployed.

*Can it document an architecture visually?* Yes. The plugin generates AWS architecture diagrams that are validated, and the output format is draw.io XML.